User approval comes before markup when Claude leads the annotation of a PDF. Claude's instructions are to lay out what it intends to annotate and, once the user agrees, to send batched commands through the `interact` tool: `add_annotations` for the markup and `get_screenshot` for the page that changed. These are the Propose and Apply steps in the default workflow of `/pdf-viewer:annotate`, a command in Anthropic's PDF Viewer plugin (GitHub repository anthropics/knowledge-work-plugins).